**Environment (Claude Tag)**

An environment in Claude Tag is the sandboxed compute configuration a session runs in, where a session is the unit of work behind one conversation. The environment includes the network access setting. One requirement applies to environments set for Slack channels: they must be scoped to the organization, not to an individual account.